# Troubleshooting guide: which layer produced the error?

The Server-to-Server OAuth example with Redis caching, part of the Zoom plugin (a partner-built Claude plugin in Anthropic's knowledge-work-plugins repository), reports failures from several places. The message identifies the layer.

| What appears | Where it comes from | Trigger |
|---|---|---|
| HTTP 401, "Authentication failed" | `tokenCheck` middleware | The token result contains an `error` |
| HTTP 500, "Token generation failed" | `tokenCheck` middleware | Getting or caching the token throws |
| Upstream status or 500, "Failed to list users" or "Failed to get user" | Users route | The call to Zoom fails |
| Console line "Redis error:" | `configs/redis.js` | The client's `error` event |

**Middleware errors** concern obtaining the token. That request authenticates with an `Authorization: Basic` header holding the base64 form of `ZOOM_CLIENT_ID:ZOOM_CLIENT_SECRET`, and its response data consists of `access_token`, `expires_in` and `scope`.

**Route errors** arise after a token is in hand. The middleware has set `req.headerConfig` to an object with an `Authorization: Bearer` header and called `next()`. The handler gives that object to axios unchanged, with `ZOOM_API_BASE` set to `https://api.zoom.us/v2`:

```javascript
const response = await axios.get(
  `${ZOOM_API_BASE}/users/${req.params.userId}`,
  req.headerConfig
);
```

A failure here returns `error.response?.status || 500`, plus a message and the error data. The list handler works the same way against `/users`.

**Redis messages** come from the exported client, which logs both `error` and `connect` events. It connects to `process.env.REDIS_URL` and, when that is unset, to the placeholder `redis://YOUR_REDIS_HOST:6379`.